Campers use a Python trip helper that asks Claude to check conditions in nearby towns. The developer wants to assemble each streamed tool call himself, without text events or other blocks polluting the result.

With the Anthropic Python SDK, a dictionary keyed by `event.index` keeps one JSON string per content block. Here `tools` holds a tool with `"eager_input_streaming": True`:

```python
tool_inputs: dict[int, str] = {}

with client.messages.stream(
    model="claude-opus-5-6",
    max_tokens=1024,
    tools=tools,
    messages=[{"role": "user", "content": "Weather in Moab?"}],
) as stream:
    for event in stream:
        match event.type:
            case "content_block_start" if event.content_block.type == "tool_use":
                tool_inputs[event.index] = ""
            case "content_block_delta" if event.delta.type == "input_json_delta":
                tool_inputs[event.index] += event.delta.partial_json
            case "content_block_stop" if event.index in tool_inputs:
                raw_input = tool_inputs[event.index]
                try:
                    parsed = json.loads(raw_input)
                except json.JSONDecodeError:
                    print(f"Invalid tool input: {raw_input}")
                else:
                    print(f"Tool input: {parsed}")
```

Each guard filters something. Entries are created only for `tool_use` blocks, only `input_json_delta` fragments are appended, and a closing block is parsed only if its index is in `tool_inputs`. Catching `json.JSONDecodeError` covers the invalid JSON that fine-grained tool streaming can deliver.